# Questions from MCP client and host developers about SEP-2567

SEP-2567 (created 2026-03-11, Final) removes sessions and the `Mcp-Session-Id` header from the Model Context Protocol (MCP). Cross-call state moves to explicit state handles: IDs such as `basket_id` that servers return in tool results and the model carries forward.

**Does my client get more complicated?**
It gets simpler. When speaking the new protocol, a client has no session identifier to store or send back, and it does not have to figure out which servers are stateful.

**Can I cache `tools/list` and other list endpoints?**
Yes, caching list endpoints becomes safe under the sessionless protocol.

**Some servers my users connect have not migrated. What happens?**
Protocol version negotiation covers it. If your client supports both versions, it uses the older one with an unmigrated server and the newer one with everybody else.

**Why not offer one version where both modes coexist?**
Caching would be lost. As long as any connected server might be session-scoped, a client cannot cache list endpoints, so the SEP avoided a version with clients supporting both modes at once.

**My host launches stdio servers. Does my process policy matter?**
It is the reason the SEP discourages process-lifetime state. Your host determines whether a server process stands for one conversation, one application launch, or something different, so the server author cannot know the scope. A server that leans on its process also cannot behave equivalently over HTTP, which has no per-client process.

**Will handles show up in my users' transcripts?**
They will. Chat logs, subagent prompts, copy-paste buffers and potentially other users' screens can all hold handles. The SEP describes this as a change in exposure surface and not a new class of vulnerability.